`chat_message:write:admin` carries the description "View and manage all users' team chat messages" among Zoom's classic OAuth scopes, which are app permissions with associated APIs. Its ten APIs are Send a chat message, Update a message, Delete a message, React to a chat message, Get a message, Get a forwarded message, Mark message read or unread, Send a chat file, Upload a chat file and List user's chat messages. The reminder, bookmark and scheduled-message APIs of `chat_message:write` are not among them. The Zoom plugin (anthropics/knowledge-work-plugins) lists these in `classic-scopes.md`.